Dynamic workflows are a beta feature of Claude Managed Agents that lets an agent handle a large task by writing a script. That script starts many agents and combines what they return. An agent asked to review hundreds of documents, for example, might write a script that starts one agent for each document. On a self-hosted Claude Managed Agents deployment, your own server executes the script in the background, and each such execution is called a workflow run.